**Does 0 to 1 mean two blocks?**

It means one. When Claude supports a claim with the opening block of a custom content document, the Claude API reports a start of 0, because blocks are counted from zero, and an end of 1, because the end is the first block left out. The second block is not cited.

```json
{"type": "content_block_location", "cited_text": "These are important findings.", "document_index": 2, "document_title": "Custom Content Document", "start_block_index": 0, "end_block_index": 1}
```

Any citation located by blocks in this way has the type `content_block_location`.